**Claude Mythos 5.2, Opus 5.5, and Sonnet 5.5 in AWS GovCloud (US)**

Claude Mythos 5.2, Opus 5.5, and Sonnet 5.5 can be used for cyber defense by U.S. public sector security teams, provided those teams are verified. The models are available to them in AWS GovCloud (US). The announcement's headline reads "Verified U.S. public sector cyber defenders can now find and fix hidden vulnerabilities with Claude Mythos in AWS GovCloud."